**Q: Do I still have to set up `allowed_tools` and `setting_sources` by hand just to turn on skills in the Python Agent SDK?**

No. Version 0.1.62 of the Claude Agent SDK for Python added a top-level `skills` parameter to `ClaudeAgentOptions`, which enabled skills on the main session without manual configuration of `allowed_tools` and `setting_sources`. It accepted three forms: `"all"` for every discovered skill, a list of named skills, or `[]` to suppress all skills.

```python
ClaudeAgentOptions(skills="all")  # every discovered skill
ClaudeAgentOptions(skills=[])     # no skills
```

Avoid wildcards in the list form. Version 0.2.129 made names such as `"*"` or `"plugin:*"` raise `ValueError` at connect time; the replacement was `skills="all"` or a `Skill(...)` rule in `allowed_tools`.